`top_p`, `top_k`, and `temperature` should be left out of requests to Claude Haiku 5.5. These three sampling parameters can return an error on this model, and the change is classed as breaking relative to Claude Haiku 4.5. The migration step is to omit all three from the request when switching models on the Claude API.